**Three requests, one turn**

Count the calls in Anthropic's inventory agent example for the Claude API, run on `claude-opus-5-6`: the first returns a tool call for product MUG-7, the second returns a tool call for supplier SUP-2, and the third returns the answer. That is three requests for a single user question. They are not three turns. The whole chain of a tool loop, beginning at the question and ending at the final reply, is treated as one assistant turn.